**Timeline of one matter in the corporate-legal plugin**

This sequence follows an example matter with the slug (short name) `acme-msa-2026` through the `matter-workspace` skill of Anthropic's claude-for-legal repository. The skill routes each request by the first token of `$ARGUMENTS`, which is one of `new`, `list`, `switch`, `close` or `none`.

**At every step.** The skill has Claude first read `~/.claude/plugins/config/claude-for-legal/corporate-legal/CLAUDE.md` and check `## Matter workspaces`. An `Enabled` value of `✗` is normal for in-house users, so Claude is to explain it without an error and point anyone who serves multiple clients to `/corporate-legal:cold-start-interview --redo` with a private-practice setting. Before writing, Claude is to show what changed and get confirmation.

**Opening.** The lawyer runs `/corporate-legal:matter-workspace new acme-msa-2026`. After the intake, Claude is to write `matter.md` from a template, put one "Opened" entry in `history.md` and leave `notes.md` empty. It is told to ask about switching and not to switch by itself.

**Activating.** `/corporate-legal:matter-workspace switch acme-msa-2026` edits the `Active matter:` line in the practice-level CLAUDE.md. No other state file tracks the active matter.

**Checking.** `/corporate-legal:matter-workspace list` shows the matters with their status and flags the active one.

**Stepping back.** `/corporate-legal:matter-workspace none` detaches from the matter and sets the line to `none — practice-level context only`.

**Closing.** `/corporate-legal:matter-workspace close acme-msa-2026` logs the close date in `history.md` and moves the folder to `matters/_archived/acme-msa-2026/`. The matter is archived and never deleted, so it can still be read for retention and conflicts purposes although it is no longer active.